`stop_reason: "refusal"` alongside a `compaction` block with `null` content means that safeguards blocked the summary on a Claude API message thread using beta threshold compaction (`compact_20260112`). An identical request might be refused again, so prefer sending the full conversation without `thread` or writing your own summary (not while an async tool call is running). Resending carries no guarantee in other cases either: it makes the API attempt another summary call, which might also fail, for example when the request has `tools`.